Contracts often arrive as a bundle of documents, and multiple review skills may apply to one bundle. If an MSA (master services agreement) comes with an Order Form that auto-renews, Anthropic's Commercial Counsel plugin uses vendor-agreement-review with saas-msa-review as an overlay. If it comes with a DPA (data processing addendum) exhibit, vendor-agreement-review applies and the DPA is noted. A SaaS subscription, Order Form and SLA (service level agreement) exhibit are all three covered by saas-msa-review. The `/commercial-legal:review` skill lists these as common combinations.